# How to pre-install Claude Code plugins on every machine

This procedure is for administrators who edit Claude Code managed settings, the policy that all machines in an organization read. It installs plugins from a marketplace, which is a catalog of plugins described by a `marketplace.json` file.

1. **Look up the marketplace name.** Open the marketplace's `marketplace.json` and copy its `name`. That value becomes the key of your entry.
2. **Register the marketplace.** Add the entry under `extraKnownMarketplaces`. Give it a `source` object, and inside that object a `source` field that states the type.
3. **Pick the source type.** A `github` source takes a `repo`. A `git` source takes a `url` and suits GitLab or an internal host. A `url` source takes the address of a hosted `marketplace.json`.
4. **Decide on updates.** With `"autoUpdate": true`, the marketplace and its plugins keep refreshing in the background. With `false`, that refresh is off.
5. **List the plugins.** Under `enabledPlugins`, write each one as `plugin-name@marketplace-name` and set it to `true`.

The two keys belong together: the first registers the catalog on each machine, and the second says what to install and enable from it.

```json
{
  "extraKnownMarketplaces": {
    "your-marketplace": {
      "source": { "source": "github", "repo": "your-org/your-marketplace" },
      "autoUpdate": true
    }
  },
  "enabledPlugins": {
    "code-formatter@your-marketplace": true,
    "deploy-helper@your-marketplace": true
  }
}
```

In this example, the text after each `@` matches the key `your-marketplace`, which in turn matches the `name` in the marketplace's own `marketplace.json`.